**New to the Anthropic Python SDK: how do I make a "Production" workspace and get its ID back?**

A workspace groups your Claude API usage inside an organization, and you create one through the Admin API. Put an Admin API key in the `ANTHROPIC_API_KEY` environment variable first, because the client reads its key from there. Then run:

```python
import anthropic

client = anthropic.Anthropic()

workspace = client.organization.workspaces.create(name="Production")

print(f"id: {workspace.id}")
print(f"name: {workspace.name}")
```

The returned object has `workspace.id`, which starts with `wrkspc_`, and `workspace.name`. Keep the ID, since archiving the workspace or managing its members requires it. A key scoped to a single workspace can't make this call.